An automation platform that passes Claude access on to its customers tried out its integration by linking its own Claude organization as a pretend customer. Those checks passed for weeks. After the app's status changed, they started returning `linked_billing_required`.

Anthropic has limited this platform's organization to billing customers, meaning each model request must be billed to a linked user profile through Linked billing (beta, in Claude Platform OAuth). For organizations under that limit, a profile linked to the app's owning organization can be billed only while the OAuth app has the status **Testing**. Every other status leads to the refusal the team now sees. Self-linked checks therefore belong in the Testing period. Moving their cost onto a real customer is no substitute, since an app owner may not bill customers for its own testing.